**A database insert that fails once in a while**

A freight-insurance back office written in Java saves every background-job event to a table whose job ID column can't be empty. Nearly every insert works. A rare one throws, and it's always an error event.

In Claude Managed Agents (beta), a workflow run is one execution of a program an agent writes to run many agents. Every `workflow_run.*` event includes `workflow_run_id`, an ID of the form `wrun_…`, such as `wrun_01J8XkN5uT3vHpLqRfWdY2`. It's empty in one case only: a `workflow_run.error` when no run was created.

The Java SDK calls the field `workflowRunId` and gives `Optional.empty()` for that case. PHP uses `workflowRunID`, and C# and Go use `WorkflowRunID`. The empty value is `null` in JSON, `None` in Python and Rust, `nil` in Ruby, and `""` in Go. Allow an empty ID for `workflow_run.error` rows and require one for the other run events.